A legal operations manager, Dana, wonders why automatic updates are not enough to keep her team's installed skills current. If the updater reports no changes, she reasons, nothing should be out of date.

The freshness guide for the legal-builder-hub plugin, part of Anthropic's claude-for-legal repository, explains the gap. A skill that nobody has touched for two years can go on shipping a regulation that has since been retired. Its files are byte-identical to what they were, so an updater that looks only at commits will consider it current forever.

Timing matters too. According to the guide, the damage happens when a user invokes the skill and relies on the stale content, not at install, when the user read a warning that is forgotten by then. That is why authors who bundle legal references declare freshness fields such as `last_verified` in their `SKILL.md` frontmatter.